# Briefing: managing a hook migration in a Claude Code plugin

**Subject.** This briefing covers the advice in the plugin-dev toolkit's hook migration guide (hook-development skill, anthropics/claude-plugins-official) on pacing, testing and housekeeping when command hooks, which run scripts, are replaced by prompt hooks, which give an LLM natural-language instructions.

**Pacing.** The guide advises against converting every hook at once. Work should begin with one hook.

**Testing.** Thorough testing is expected, with a specific goal: confirming that whatever the command hook caught, the prompt hook catches too.

**Scope.** The migration is described as an opportunity to enhance validation, so authors are told to look for improvements.

**Old scripts.** Archiving is recommended, in case the logic needs to be referenced. The guide's complete example shows this with a sample plugin named `my-plugin/`. Once its `hooks/hooks.json` is switched to prompt hooks, the files `validate-bash.sh`, `validate-write.sh` and `check-tests.sh` leave `scripts/` and go into `scripts/archive/`. Deleting them is offered as the other option.

**Documentation.** The README should record the reasoning, explaining why the prompt hook is better.

**What a migrated entry looks like.** Prompt hooks in the example are not limited to the `PreToolUse` event. The migrated `hooks.json` also includes an entry under `Stop`, shown here without the rest of the file:

```json
{
  "Stop": [
    {
      "matcher": "*",
      "hooks": [
        {
          "type": "prompt",
          "prompt": "Verify tests were run if code was modified"
        }
      ]
    }
  ]
}
```

This `Stop` hook uses the matcher `"*"`, and its whole instruction is one conditional line about running tests after code changes.